API version `2023-06-01` of the Claude API, the version sent by the `anthropic` Python SDK 1.x, still has the sampling parameters `temperature`, `top_p` and `top_k`. SDK 1.x removed them from its method signatures only, and on this API version the model decides whether a request carrying one is accepted. API version `2026-10-21`, which SDK 2.x sends, behaves differently: it rejects all three parameters on every model.